Claude Design is a named kind of Claude artifact meant for design work. It is best for producing a design or a clickable prototype that uses a brand's colors and type. As with Claude's other kinds of artifacts, a person can specify Claude Design in the request, or describe the work and let Claude pick the kind that fits the task.